**Release-day triage: cache numbers moved after a deploy (Claude API, Python)**

A deploy can shift prompt-cache behavior without anyone editing the prompt text. The cache reuses a prefix only when its bytes match an earlier request up to a `cache_control` breakpoint, and only within the same cache scope. Ask what else the release touched.

**Did routing change?** Suppose half the fleet now sends through a second workspace. On the Claude API, Claude Platform on AWS and Microsoft Foundry, each workspace writes and reads its own entries, so identical prompts stop helping one another. Rule this out before opening the prompt code.

**Did the model change?** Going from Claude Opus 4.8 to Claude Opus 5 halves the minimum cacheable prefix, from 1024 tokens to 512. A marked 700-token prefix that used to report `cache_creation_input_tokens: 0` begins creating entries with the code untouched. New writes of that kind are expected.

**Did serialization change?** Search the diff for lines like these:

```python
catalog_text = json.dumps(catalog)
regions = ", ".join(region_set)
```

An unsorted dump and iteration over a `set` are both non-deterministic. The content means the same thing, yet the bytes can differ, and the cache misses with no warning. The stable versions are:

```python
catalog_text = json.dumps(catalog, sort_keys=True)
regions = ", ".join(sorted(region_set))
```

**Did new dynamic content enter the prefix?** For each value found, pick one remedy. Content that must stay in the prefix has to be made deterministic, as above. Content that must vary belongs after the last breakpoint. Content that the model never needed can be removed.